**How chat and session tags assign usage to a value**

Chat and session tags label chats, Claude Code sessions and Cowork sessions outside claude.ai projects. In a Usage and Cost Analytics API report that includes them, the location of the usage decides which tag value it counts toward. Usage in a project goes to the project's value. Usage outside a project goes to the value on its own chat or session. These reports are in beta for eligible Claude Enterprise organizations.